**Where to create the key, and who bills for it**

A two-person startup makes a language-tutoring app on Claude Platform and wants to hold the key behind its stored data. One founder proposes generating a key on a laptop and keeping it in the team's password manager.

Customer-managed encryption keys (CMEK) work through a cloud key management service (KMS). The key lives in one of three places: AWS KMS, Google Cloud KMS, or Azure Key Vault. It has to be in such a service because Anthropic asks the KMS to wrap or unwrap a data key, the key that actually encrypts stored data, when writing or reading. The customer's key stays in the KMS throughout.

The founders should pick one of the three services and create the key there. They should also check its pricing for their budget, since the cloud provider might charge for the key.